# Decision guide: which MCP Inspector sessions to terminate

In the MCP (Model Context Protocol) Inspector web client, the backend keeps each connection to a server as a *session*. A session can last longer than the browser tab that opened it. After a tab closes or reloads, the session stays for 60 seconds so that a reload or an OAuth redirect can resume it. The backend then closes it, and a stdio server process ends with it.

To review sessions, click **Active sessions** in the header, immediately left of **Client settings**. The list covers all tabs. A row gives the server, session ID, transport, status, creation time, the last time a tab was attached (`now`, or `never`), and the number of queued events.

| Status | What it tells you | Decision |
| - | - | - |
| **This tab** (also shows **Attached**) | The current tab is using it. | Keep it while you work here. |
| **Attached** | A tab is connected now. | Terminate only if that tab is finished, since it is told that the connection was terminated. |
| **Detached** | No tab is attached, and events queue until a tab reattaches or the backend closes it. | Leave it if a reload or redirect is under way. Otherwise end it. |
| **Closed** | The transport died, for example a stdio process exited or crashed. | Terminate it to clear the row. |

**Terminate** closes the connection, stops the session's stdio server process and removes the entry, with no restart of the Inspector. Use the refresh button to re-read the list. Use **New tab** when you want a second Inspector tab with a separate session.